**How far one row of the Claude API eligibility tables reaches**

Every Claude API feature that Anthropic rates for data handling gets a row in a feature eligibility table. The tables group features the way the Features overview does and measure them against three arrangements: legacy zero data retention (Legacy ZDR), Enterprise Frontier Safeguards zero data retention (EFS ZDR, in beta), and HIPAA readiness. A cell holds one of three values.

"Yes" is full eligibility. One limit comes from the model: Covered Models such as Claude Opus 5.6 ordinarily require 30-day retention, so under Legacy ZDR a "Yes" extends to such a model only when the organization qualifies to use it under Legacy ZDR.

"Yes (qualified)" still means that prompts and Claude's outputs are not stored. The feature does keep a bounded technical artifact for a short time in order to function, and the row's Details column names it.

"No" means ineligible, which is different from disabled. Under any of the three arrangements, the API can't be counted on to stop the call unless Details says otherwise. The Files API (`/v1/files`) is rated "No" for ZDR, so files that a ZDR organization uploads sit outside its arrangement and follow the feature's own policy: they are retained until they are explicitly deleted or reach their configured expiration. Batch processing shows why Details matters, because under EFS ZDR the Batch API refuses new batches for some organizations.

A row also has a product boundary. The platform features table collects features related to both the Messages API and Claude Managed Agents, some of them offered in only one of the two, but its values describe the Messages API alone.